An agent partway through its work might need a different tool setup or a changed MCP server configuration. Since May 19, 2026, those two configurations, as associated with an active session, could be updated. The capability was released as part of Claude Managed Agents, and it covered both the agent's MCP servers and its tools.